A team that wants to pick up a cut-off Claude turn on Amazon Bedrock (`bedrock-runtime`) first has to look at which Bedrock API its code calls. If the answer is Converse, the calls must move, because Converse lacks support for resuming. The API to move to is InvokeModel, in its streaming or its non-streaming form. The capability the team gains is Resumable Messages, a beta feature on Amazon Bedrock that is unavailable in AWS GovCloud.